**Worked Example: Bringing an Application onto Langfuse from Claude Code**

Consider a developer whose LLM application has no tracing yet and whose prompts sit as fixed text inside the code. The developer has installed the Langfuse plugin, listed in the Claude plugin marketplace on claude.com, which supplies Claude Code with skills for Langfuse, the open-source LLM engineering platform for tracing, prompt management and evaluation. The plugin is used by asking Claude for help with Langfuse tasks in ordinary language.

The first request concerns tracing:

```
Set up Langfuse tracing in my project
```

For this job the plugin has a guided instrumentation workflow. It assesses the project's current setup and adds three things: proper span hierarchy (the nesting of the spans that make up a trace), token tracking, and PII masking, where PII means personally identifiable information.

The second request deals with the prompts:

```
Migrate my hardcoded prompts to Langfuse
```

This matches the plugin's prompt migration skill. The skill takes an inventory of the prompts in the codebase and moves them to Langfuse, with versioning and labeling.

Later, the developer can look at what the application has recorded, or ask a how-to question, with requests in the same natural style:

```
Query my recent traces using the Langfuse CLI
```

```
How do I capture user feedback with Langfuse?
```

These requests, like "Add a Langfuse experiment gate to my CI pipeline", are examples that the plugin's marketplace listing gives.